**Why the macOS export example uses `umask 077`**

Every local account on a Mac can, by default, read a new folder made directly in a home folder, and every user of a Windows PC can read one made directly under `C:\`. That matters for exports of Claude Office add-in data, which must be handled as secrets and receive no permission settings from the scripts themselves. The destination alone decides privacy, and an already existing destination retains whatever permissions it had. To address the Mac default, the example in Anthropic's `claude-for-msft-365-install` plugin begins with `umask 077`:

```bash
(umask 077; ./scripts/export-addin-data.sh --out ~/claude-export)
```